**Q: Our harness slips a one-turn reminder into each Claude API request and removes it on the next. Could that explain our poor cache hit rate?**

It could. Deleting the reminder alters the history, and prompt caching needs the earlier prompt to reappear unchanged. Send the reminder as a turn-scoped system message with `clear_at: "next_user_message"`, then leave that message in the transcript on later requests instead of removing it yourself.

The option is in beta behind the header `mid-conversation-system-clear-at-2026-08-21`. It covers the same models as mid-conversation system messages: Claude Opus 4.8, 5, 5.5 and 5.6; Claude Fable 5, 5.1 and 5.2; Claude Mythos 5, 5.1 and 5.2; Claude Sonnet 5.5 and 5.6; and Claude Haiku 5.5.